# Change review: editing routing rules and group order in Claude for Government

Edits on the Identity and access page can affect people who already have accounts. A tenant administrator can review a planned change against these questions. Routing rules place people in organizations: sign-in rules run at each sign-in, and provisioning rules run when the directory creates or updates someone through SCIM.

**Does the change add a rule?** After the match type (sign-in rules only), value, and target organization are chosen and **Add rule** is clicked, the rule lands last in the list. Plan a reorder if it needs a higher priority.

**Does it remove the only rule covering some people?** Removal is **Remove** followed by a confirmation. Existing people left with no matching rule keep their organization and can still sign in. People with no account yet are refused.

**Does it touch a rule listed as Anyone with IdP group?** Removing this identity provider group rule, or moving it lower, can move people already in its organization the next time they sign in.

**Does it add, reorder, or remove a provisioning rule?** Any of the three can move users who are already placed. These rules live in the **Provisioning rules (SCIM)** section, shown once SCIM is connected, and can name only directory groups that have already synced.

**Does it reorder the directory groups?** The list of SCIM-pushed groups, shown with member counts, sets the priority for seat-tier mappings and for group-level configuration on the Config page. For someone in more than one group mapped to a seat tier in their organization, a new order can change their tier before the next directory sync.